To make a spending report readable, a developer at a book publisher with several imprints keeps a spreadsheet by hand that matches project IDs such as `claude_proj_...` to titles like "Spring catalog". She would like the script to look up the titles itself, using the same company-wide key that fetches the costs.

That key belongs to the parent organization. In Claude Platform's usage and cost analytics API (beta header `analytics-usage-cost-2026-08-24`), it reports across child organizations and can group rows by `claude_project_id` when every organization read has access to project tags. It can't call Get Chat Project Usage or Get Project Usage, however, so it can't fetch project names.

Her script therefore needs each imprint's own Analytics API key. It retrieves the names one child organization at a time, then joins them to the parent-level rows on `claude_project_id`.